**Secure file operations through MCP**

Letting a Large Language Model (LLM) work with files raises the question of what it may access. The Model Context Protocol (MCP) has an official reference server that pairs secure file operations with access controls that can be configured, and its name is Filesystem. It belongs to the current set of reference servers and is found at `src/filesystem` in `modelcontextprotocol/servers` on GitHub.